A lawyer and a salesperson at one company compare their triage reports on confidentiality agreements and notice different lines at the very top. This follows from the nda-review skill in Anthropic's commercial-legal plugin (claude-for-legal repository). For all three triage results, GREEN, YELLOW and RED, Claude is told to prepend the work-product header found in the `## Outputs` section of `~/.claude/plugins/config/claude-for-legal/commercial-legal/CLAUDE.md`. That header differs by user role, which is set in `## Who's using this`.

Each output template reserves the first line for it:

```markdown
[WORK-PRODUCT HEADER — per plugin config ## Outputs]

## NDA Triage: [Counterparty]
```

The wording of the header comes from the config, so the two colleagues can check `## Outputs` and `## Who's using this` to see which version applies to their role.